**Q: I'm adding a Claude-powered help page to our intranet, and it's the only place that needs our room booking API. Everyone says I need an MCP server for that. Do I?**

You don't. When a single app built with the Claude API is all that needs your system, direct API calls are the right choice. Your help page offers Claude a tool, for example `book_room`, and the page itself books the room by calling the room booking API. The limit is that this works only within that app. If staff also need to book from chat in the Claude app or from Claude Code, a remote MCP (Model Context Protocol) server becomes the better fit.